**Tool permissions on a Claude connector**

**Tool permissions** appears on the page of a connector you have added to Claude and governs the connector's tools, the actions Claude can take in the linked service. There are four choices: **Always allow**, **Needs approval**, **Always ask**, and **Blocked**. You can apply one to each group of tools or to a single tool. **Always ask** has Claude ask even in **Auto** mode, though not every account has that option.